**I started a Claude Managed Agents session over raw HTTP and all I kept is the session ID. Is there a URL where I can look at its trace? Our API key lives in a team workspace, if that matters.**

There is, and the workspace does matter. A Managed Agents session (beta `managed-agents-2026-04-01`) has its trace at this address:

```
https://platform.claude.com/workspaces/default/agents/sessions/<session_id>
```

The session ID is the `id` that `POST /v1/sessions` returned. For `sesn_abc123`, the link is:

```
https://platform.claude.com/workspaces/default/agents/sessions/sesn_abc123
```

The `default` segment is correct only for an API key in the Default workspace. Since your key belongs to a different one, put that workspace's ID in place of `default` and leave the rest of the path unchanged.